An upstream repository that has gone private or been renamed answers a release lookup with a masked HTTP 404, which looks exactly like a repository that has published no release. Both cases lead to the same quiet result: the plugin's pin stays where it is and the entry lands in `skipped`. Rate limits, transport errors and other non-404 failures are handled loudly, with a per-entry skip that states the HTTP status. These rules govern `releases-only` entries in the `bump-plugin-shas` action from anthropics/claude-plugins-community.